**Q: The Browser Use Demo in claude-quickstarts has a Streamlit interface, so I have to start the Streamlit server before running pytest, right?**

No server is needed. The tests of Anthropic's Browser Use Demo mock all Streamlit components, replacing them with stand-ins so that the suite can run without a running Streamlit server. The test README lists the mocked components as `st.session_state`, `st.chat_message`, `st.markdown`, `st.write`, `st.error`, `st.code`, `st.image`, `st.chat_input` and `st.stop`.

The complete Streamlit mocking setup comes from the `mock_streamlit` fixture in `conftest.py`. With the test dependencies installed, you can go straight to the test command:

```bash
pytest tests/
```